A translator named Wei has a folder on his computer from a trusted colleague, holding skills and commands for Claude. He doesn't know how to get it into his account or which level of the folder to compress.

The folder is a Claude plugin, and he can upload it as a `.zip` or `.plugin` file. Zipping either the plugin folder itself or its contents works, as long as the archive holds one `.claude-plugin/plugin.json`.

1. Open the plugins page, claude.ai/customize/plugins.
2. Select **Add** (or **New**), then **Upload plugin**.
3. Choose the file and select **Upload**.

The plugin then appears in his list of plugins. Anthropic's directory checks don't cover uploads, so the file must come from a trusted source. On Team and Enterprise plans, a member who doesn't see **Upload plugin** asks an Owner whether members can add their own.